Inserting `WithRawResponse` between the client and `Messages` makes Anthropic's C# SDK hand back the HTTP response of a Claude API call, headers included. The parsed result is still available: awaiting `Deserialize()` on that response gives the usual `Message`. The example declares the response with `using var`.

```csharp
AnthropicClient client = new();

using var response = await client.WithRawResponse.Messages.Create(new MessageCreateParams
{
    Model = "claude-opus-5-6",
    MaxTokens = 1024,
    Messages = [new UserMessageParam { Content = "Hello" }],
});

Message message = await response.Deserialize();
```